Up to 100 of a customer profile's connections to a Claude Platform OAuth app (beta) come back when you call `GET /v1/user_profiles/{id}`, whatever the profile's connection status is. Code shouldn't assume that it has received every connection, since the response signals a possibly incomplete list by setting `truncated`. The connections themselves, each linking a customer's Claude organization to the profile, are found in `oauth_connections.data`.